**Worked example: reading three judge verdicts**

The Claude Cookbook's Retrieval Augmented Generation guide (July 2, 2024) scores its pipeline on 100 questions. A judge model reads the Generated Answer beside a reference Correct Answer, writes its reasoning inside `<explanation>` tags and returns `true` or `false` inside `<is_correct>` tags. The recorded run paired Claude 3 Haiku as generator with Claude 3.5 Sonnet as judge. Three cases from that run show how verdicts were reached.

**Case 1: similarity between Voyage embeddings.** The reference said that two Voyage embedding vectors can be compared by dot product or by cosine similarity, and that the methods are equivalent because Voyage normalizes its embeddings to length 1. The generated answer gave both methods and the same reason, in a slightly different order.
Verdict: `<is_correct>true</is_correct>`

**Case 2: a model for high-throughput work.** The reference, written for the Claude 3 models, named Claude 3 Sonnet as the best balance of intelligence and speed for tasks such as sales forecasting and targeted marketing. The generated answer argued in detail for Claude 3 Haiku. Claude 3.5 Sonnet treated this as a direct contradiction of the core claim and noted that detailed reasoning did not make it correct.
Verdict: `<is_correct>false</is_correct>`

**Case 3: a missing date.** The generated answer correctly said that a tool was available through the Developer Console, but it dropped the release date, May 10th, 2024. The judge counted the date as critical information.
Verdict: `<is_correct>false</is_correct>`

Cases 2 and 3 failed for separate reasons, one by contradiction and one by omission. The omission rule also applied to lists: an availability answer with Canada and Europe but without the United States was judged incomplete and therefore incorrect.